**Teaching Claude Tag which untagged messages to answer**

Channel memory is where Claude Tag saves instructions that members ask it to remember. To have Claude answer more kinds of untagged messages in a channel, tell it which kinds, in that channel, and ask it to remember:

```
@Claude remember for this channel: answer questions about the deploy process without waiting to be tagged
```

The instruction is saved to channel memory, and Claude applies it to everyone's messages in that channel, not just those of the person who wrote it.